`installation_preference` is a field of a Plugin installation setting in the Plugins API, which is available to Claude Enterprise organizations only. It holds the setting that the target, either the whole organization or one RBAC Group, has for the Plugin. The named values are `required`, `auto_install`, `available` and `not_available`. A value that the API does not yet name is returned as stored. The field appears in results from `GET /v1/organizations/plugins/{plugin_id}/installation_settings`.